**Provisioned fast mode access for Claude Opus 5 in Claude Code**

Provisioned fast mode access is an extra requirement for Claude Console organizations that run Claude Code fast mode, the higher-priced, lower-latency configuration, on Claude Opus 5. It comes on top of an admin enabling fast mode at Capabilities > Claude Code. While the organization lacks this access, its fast mode requests on Opus 5 hit the fast mode rate limit and fall back to standard speed. Fast mode for Opus 5 is in research preview.